The founder of a small meal-planning app sees that well-known services now work inside conversations with Claude. She wants her product there too, and she also wants to read up on how connecting apps works before she tries it herself.

Anthropic's April 23, 2026 announcement points to two places. The first is the Claude connectors directory, which lists connectors, the links that give Claude access to a service on a user's behalf. Anthropic invites anyone who builds a product that would be useful in Claude to submit it to that directory, whose full list is at claude.ai/directory/connectors. The second is Anthropic's Help Center, which has more information on getting started with connectors, along with security and privacy best practices for connecting data sources to Claude.